**Q: New here. A teammate told me that deleting an EFS customer's user profile means "archive, then delete." Is that everything?**

Those are two of five steps. For an Enterprise Frontier Safeguards (EFS) customer whose user profile has a linked workspace, Claude Platform's order is:

1. Stop every request carrying the user profile ID, have the customer respond to open Safety Cases, and wait until they close.
2. Download the files and results you need, and delete those you must erase.
3. Archive each linked workspace, which detaches its bucket and can't be undone.
4. Wait 3 hours if a bucket was attached, since the API refuses the delete until then.
5. Send the delete request.

Step 2 must precede archiving, because files and message batch results can't be downloaded or deleted afterward.